At the end of each quarter, a research consultancy's office manager downloads the organization's Claude data so that he can index past work in a searchable archive. This quarter, several consultants did most of their work by briefing Claude once and letting it run threads in parallel.

Those consultants were using the new version of Claude projects, in public beta on Team and Enterprise plans, and it affects his routine. Data exports don't include the new version of projects yet, so the file he downloads won't cover that work.

He shouldn't treat the export as a complete record for the quarter. An owner who relies on exports should weigh this gap before turning on Project coordinator, the setting that enables the new projects for the organization.